`bundle_id` is the only required argument of `anthropic_beta_claude_tag_bundle_targets`, a data source in the public beta Anthropic Terraform provider. It is a String that holds the Bundle's identifier, and such identifiers start with `capp_`. The data source uses it to select the Bundle whose Bundle Targets (its attachments to Slack channels or Slack workspaces) are returned. The other two arguments, `betas` and `max_items`, are optional.

```hcl
data "anthropic_beta_claude_tag_bundle_targets" "example" {
  bundle_id = "capp_..."
}
```